After twenty years building a regional service company, Ruth is ready to sell, but she assumes her business is too small for a bank to run a thorough sale.

Anthropic's case study on OffDeal, an AI-native investment bank, addresses owners in her position. OffDeal brings full-service M&A (mergers and acquisitions) advisory to businesses making $1 to $20 million in annual profit, a segment the case study calls the largest by deal count but historically the least served. The case study says that, a year in, businesses that historically couldn't attract investment banking coverage get the same rigor of process, from buyer sourcing to deal execution, that was once reserved for much larger transactions. OffDeal pairs bankers with software engineers and uses Archie, its agent built on the Claude Agent SDK, across every phase of a deal.